Testing a research idea for weaknesses takes up a full page in the deliverable of the bio-research plugin's Intuition Pumps skill from Anthropic. That page separates fixed from floating parameters, assesses key assumptions and their risk, notes which ideation traps were avoided, lays out Plan B and Plan C, places the work in the literature, and ends with the first 3 concrete experiments or analyses to run. It is the second page of the Problem Ideation Document, headed Critical Analysis.